**New admin here. The API part of my Claude Tag audit is finished. What do I still need to look at by hand, and where?**

Open claude.ai and check two things. The first is any Bundle (a named set of access, such as connectors and repositories) that is attached to something other than a Slack channel or workspace. Examples are your Slack defaults, which are the organization-wide values, and a rule that covers many channels. The Claude Tag API's target lists don't show those attachments. The second applies if your organization connected a Slack Enterprise Grid: look for Grid workspaces that aren't set up, because the API's lists omit them. Then flag whatever your policy forbids. The API is in beta and open to Claude Enterprise organizations only.